Two Helm installs of the MCP tunnel stack in Claude Enterprise stay apart through their names and their working directories. Give the newer install a fresh directory so that the older one's `values.yaml` and `rendered.yaml` remain as they are. Then apply the newer install's name, for example `mcp-tunnel-3`, to both its release and its namespace. If you look for that install's certificates later, they're in a Secret with that same name.